A litigation support analyst is planning how her team will set up new RelativityOne workspaces through Claude. Her question is practical: after asking for a workspace, is there a way to follow up on that request, or to wait for it?

The Relativity plugin in the Claude marketplace includes two tools for workspace creation jobs, listed directly after the tool that creates a workspace:

```
relone_create_workspace
relone_get_workspace_create_job
relone_wait_for_workspace_create_job
```

The names separate the roles. `relone_create_workspace` creates the workspace, `relone_get_workspace_create_job` gets the creation job, and `relone_wait_for_workspace_create_job` waits for it. For following up, the analyst's tool is the "get" one. For holding on before the next step, it is the "wait" one. All three are among the plugin's 24 tools for RelativityOne.